**Claude Sonnet 5.5 and Haiku 5.5 as the source of thinking blocks**

Claude Sonnet 5.5 writes thinking blocks that Claude Fable 5.2, Mythos 5.2, Opus 5.6, Opus 5.5, Sonnet 5.6, and Sonnet 5.5 can read under preserved thinking. Claude Fable 5.1, Mythos 5.1, and Haiku 5.5 can't read them. Claude Haiku 5.5 blocks are read by those same six models and by Haiku 5.5 itself, which leaves Fable 5.1 and Mythos 5.1 as the models with preserved thinking that can't use them.